Anthropic's Privacy Policy has an exception for commercial use. It does not apply where Anthropic acts as a data processor, meaning that it processes personal data on behalf of commercial customers who use Anthropic's Commercial Services. In those cases the commercial customer is the controller. People who want to know how their personal data is handled there can review that customer's own policies.